**Old Claude Code versions pile up and `claude doctor` warns about the launcher**

When `claude doctor` says the launcher `was not created by the native installer`, and all previously installed Claude Code versions are still in `~/.local/share/claude/versions/`, both symptoms share one cause on macOS and Linux. The installer's symlink at `~/.local/bin/claude` has been swapped for a custom launcher script. Because Claude Code can't determine which version that script needs, it holds on to all of the installed versions.